**How "Hello!" crosses the wire in pieces**

A short reply streamed from the Claude Messages API can be split over several events. Below, the word and the punctuation mark come separately, and together they spell "Hello!":

```sse
event: content_block_delta
data: {"type": "content_block_delta", "index": 0, "delta": {"type": "text_delta", "text": "Hello"}}

event: content_block_delta
data: {"type": "content_block_delta", "index": 0, "delta": {"type": "text_delta", "text": "!"}}
```

To pick out events like these, look for the event type `content_block_delta` and then for a delta whose type is `text_delta`.